**How `create-mcp-app` responds to a plain request**

The `create-mcp-app` skill, once installed, comes into play from an ordinary request to the AI coding agent, for example:

```
Create an MCP App that displays a color picker
```

The agent recognizes that the skill is relevant, loads its instructions, and then scaffolds a complete project with server, UI, and configuration files. An MCP App is an interactive UI application for the Model Context Protocol (MCP).